New hires at Leila's company post questions in the onboarding channel in Slack, such as where to find the travel form. They don't know that Claude is in the channel, so they never tag it, and Leila ends up tagging Claude on their behalf.

Her company uses Claude Tag, which makes Claude a member of the Slack workspace. The usual way to get a reply is to tag Claude in a channel it has been added to, but Claude Tag can also answer messages that carry no tag. This applies to the kinds of messages that a user names, not to everything posted. Leila can name the type she cares about, for example new-hire questions about company processes, and Claude can then respond to those in the channel without anyone tagging it first.